# Design note: retry policy for Claude API requests under linked billing

Our service uses linked billing, a Claude Platform OAuth feature in beta, so that customers' Claude organizations pay for their Claude API requests. This note sets different retry behavior for three errors.

| Error | Resend unchanged? | Action |
| --- | --- | --- |
| 503 `overloaded_error` | Yes | Back off, and honor `retry-after` |
| 401 `authentication_error` with a customer's token | No | Use the newest access token, or refresh the OAuth tokens |
| 429 `enforced_spend_limit_reached` | No | Request a higher cap, or wait for the next month |

**503.** The API was unable to confirm whether it can bill the customer, so the request was neither served nor billed. We retry with backoff, and when a `retry-after` header is present we wait at least that long. Requests that bill no customer need the same handler, because they get this error when the API can't read our organization's billing settings.

**401.** The customer's access token expired, was replaced by a refresh, or was revoked. The handler must not mark a customer as disconnected because `error.message` contains "revoked". A refresh revokes the previous token as well, so a worker holding an older token can see that word while the connection still exists.

**429.** This code reports that our own organization hit the monthly spend cap of its usage tier. Resending fails even if we switch the request to one that we pay for. The customer's cap for our app isn't involved, so we don't ask customers to act. We alert our own team, who can request a higher monthly spend cap. Otherwise the wait lasts until the next month begins (UTC).